**`client.messages()` or `client.beta().messages()`: when do I need the second one?**

*Both show up in Java examples for the Claude API and I can't tell what separates them.*

Use the second when you want a beta feature. In the Anthropic Java SDK, most beta API features are reached through the client's `beta()` method, so a beta Messages call reads `client.beta().messages().create(...)`. The word is "most", since not every beta feature is guaranteed to sit behind that method.

There is a second step as well. Each beta feature has a beta header that enables it, and you add that header with `.addBeta()` while building the message parameters. This builder line, for instance, enables context editing:

```java
.addBeta(AnthropicBeta.CONTEXT_MANAGEMENT_2025_06_27)
```

So `beta()` gets you to the beta API, and `.addBeta()` names the particular feature.